# Design note: schema-based features in a feedback service

**Context.** A service built on the Claude API classifies customer feedback and also gives Claude tools to call. Classification uses structured outputs, which return JSON in the shape of a schema included in the request. The tools use strict tool use, meaning each one is marked `strict: true`. This note records which models the team can pick from and what happens to request data.

**Model options.** The team is evaluating the Fable and Mythos families. For structured outputs, the supported Fable models are `claude-fable-5-2`, `claude-fable-5-1` and `claude-fable-5`. The supported Mythos models are `claude-mythos-5-2`, `claude-mythos-5-1`, `claude-mythos-5` and `claude-mythos-preview`. The classifier's configured model should be one of these seven identifiers if it stays within the two families.

**Data handling for classification.** Structured outputs carry qualified eligibility for zero data retention (ZDR). Neither the prompts that contain feedback nor the outputs Claude produces are stored. The JSON schema is the sole cached item, and it remains for up to 24 hours since last use. Restrictions apply to Covered Models, so the team should determine whether its chosen model is one of them.

**Data handling for tools.** The strict tools need no separate analysis. Strict tool use shares its grammar pipeline with structured outputs, and one set of ZDR terms applies to both. For a tool with `strict: true`, prompts and outputs likewise go unstored, and caching is limited to the JSON schema under the same 24-hour window measured from last use.